**Briefing: /eval-builder enters beta in Claude Code**

On December 14, 2026, Anthropic announced /eval-builder, a command in beta in Claude Code. It works alongside /code-review, the Claude Code command for reviewing code, and it answers a question about a team's own history: which of the bugs the team introduced in the past would /code-review have caught? The team can then use that answer to tune the rules that /code-review follows.

The command measures /code-review against the developer's own code. One occasion Anthropic names for using it is the moment after a bug slips through review.

The measurement rests on a test set drawn from the repository's past. /eval-builder helps assemble it from old pull requests that introduced bugs the team later fixed, so each case comes with a bug that is already known. It runs /code-review on every one of those pull requests in the state it was in at merge time. The resulting report says which of the known bugs /code-review would have caught.

Two conditions apply to access and cost. The beta is open to eligible Claude subscriptions. Both stages of the work, building the test set and running the evals (the runs of /code-review over that set), count toward the user's usage.